# One context, two retrievers: Contextual BM25

In Contextual Retrieval, Claude generates a description that situates each chunk of a document, and the chunk is embedded together with that context. Contextual BM25 reuses the description for keyword ranking. The Python implementation in the Claude Cookbook guide "Enhancing RAG with contextual retrieval" (September 13, 2024) achieves the reuse with a small helper. It reads the `metadata` of `ContextualVectorDB`, the class that stores the contextual embeddings, and feeds it to the keyword index class `ElasticsearchBM25`:

```python
def create_elasticsearch_bm25_index(db: ContextualVectorDB):
    es_bm25 = ElasticsearchBM25()
    es_bm25.index_documents(db.metadata)
    return es_bm25
```

Because the records come from the vector database, the context that Claude already wrote supports embeddings and keyword search alike.

Each metadata record becomes one Elasticsearch action with an `_index` and a `_source`. The raw chunk, stored as `original_content`, is written to a field named `content`. The values of `contextualized_content`, `doc_id`, `chunk_id` and `original_index` keep their names. `index_documents` sends the actions with `bulk` and then refreshes the index.

The five fields play two roles. Both `content` and `contextualized_content` are `text` fields with the `english` analyzer, and these are the ones searched. The remaining three are identifiers with `"index": False`: `doc_id` and `chunk_id` of type `keyword`, and `original_index` of type `integer`.

At query time, a `multi_match` query covers both text fields:

```python
{"multi_match": {"query": query, "fields": ["content", "contextualized_content"]}}
```

A term can therefore match the original chunk or its explanatory context. `ElasticsearchBM25.search` refreshes the index before querying and uses `k=20` unless told otherwise. Every hit comes back with `doc_id`, `original_index`, `content`, `contextualized_content` and `score`.